Two subsidiaries of an elevator-maintenance group follow the same setup guide for their internal parts-lookup tools. One admin meets a mandatory checkbox about health information, and the other never sees it.

The difference lies in their agreements with Anthropic. On Claude Models on Google Cloud (Anthropic managed), this extra step in the Enterprise Frontier Safeguards (EFS) beta applies to some organizations that already have EFS access: those with both a Legacy Zero Data Retention (ZDR) arrangement and a Business Associate Agreement (BAA). For them, the Claude Console shows a required checkbox about protected health information (PHI) each time EFS is turned on for a workspace, so the guide should list it as a per-workspace step. EFS isn't covered under a BAA, and PHI must not be sent to a workspace that uses it.